Three key types are on the whiteboard at a ski resort, where a developer is preparing a company-held key for a Claude-based trail-conditions writer. Nobody has yet looked at which tier the team's Azure vault is on, and that tier narrows the list.

For a customer-managed encryption key (CMEK) in Azure Key Vault, the vault's SKU, reported by `az keyvault show` as `properties.sku.name`, determines what can be created:

| Key type | `--kty` | Size | Vault SKU |
| --- | --- | --- | --- |
| AES, hardware-protected | `oct-HSM` | 256-bit | Premium |
| RSA, hardware-protected | `RSA-HSM` | 3072-bit or larger | Premium |
| RSA, software-protected | `RSA` | 3072-bit or larger | Standard or Premium |

If the SKU is `"standard"`, software-protected RSA is the only choice. A `"premium"` vault supports all three types, including 256-bit AES, which Anthropic strongly recommends for every new key.